An IT architect at a toy retailer proposes delaying AI work. The systems don't connect, holiday peaks distort every forecast, and he can't hire the right people.

Anthropic's article "How leading retailers are turning AI pilots into enterprise-wide transformation" names these same three obstacles as problems beyond investment. Technology stacks are fragmented across e-commerce, POS (point of sale), inventory and CRM (customer relationship management) systems that weren't designed to work together. Seasonal demand cycles make ROI, or return on investment, hard to model. Teams that understand both retail operations and AI capabilities are "hard to find and harder to keep."

His list is therefore a recognized one, but the article does not support his conclusion. Anthropic says that the organizations making progress "have stopped treating these as reasons to wait."